**The `iss` parameter in MCP authorization**

`iss` is the authorization response parameter, defined by RFC 9207, that a Model Context Protocol (MCP) client compares with the issuer it recorded. The 2026-07-28 revision of the MCP specification (SEP-2468) set four rules:

- Authorization servers SHOULD include `iss` in authorization responses.
- Clients MUST validate a present `iss` against the recorded issuer before redeeming the authorization code.
- Clients MUST reject a response lacking `iss` if the authorization server advertises support for it.
- Clients MUST NOT use authorization server metadata whose `issuer` differs from the issuer identifier used to look it up.